**Is staying under 3.75 megapixels enough for screenshots on Claude Opus 4.7 and later?**

*My computer use resize check just compares width × height with 3,750,000.*

That figure is an approximation. The real total limit for the high-resolution tier (Claude Opus 4.7 and later) is 4,784 visual tokens, counted as `⌈width / 28⌉ × ⌈height / 28⌉`. Each side rounds up, so a pixel total can pass while the token count fails. In Python:

```python
import math

def visual_tokens(width, height):
    return math.ceil(width / 28) * math.ceil(height / 28)

visual_tokens(2500, 1490)  # 90 * 54 = 4860, over the limit
visual_tokens(2560, 1440)  # 92 * 52 = 4784, fits exactly
```

The 2500x1490 image has 3,725,000 pixels, under your threshold, yet it's too large. Size to the visual-token limit, and keep the long edge within 2,576 pixels.